**Seconds or milliseconds? Setting a 10-second memory sync on `EnvironmentWorker` for self-hosted Claude Managed Agents.**

Each SDK has its own unit for this option, which sets how often the worker reconciles memory stores with the files in your sandbox:

| SDK | Unit | Ten seconds |
|---|---|---|
| Python | seconds | `memory_sync_interval=10` |
| TypeScript | milliseconds | `memorySyncIntervalMs: 10_000` |
| Go | duration | `MemorySyncInterval: 10 * time.Second` |

Leaving it out gives you 15 s, and the lowest allowed interval is 5 s. A shorter interval shrinks the window in which local files and the store disagree, and you pay for that with more memory-store requests. Avoid `None`, `null` or a negative Go duration as a way of tuning it, since those values switch memory support off entirely.